**Blocking a tool call with exit code 2 instead of JSON**

*My PreToolUse script just prints an error and exits 2. Is that any different from returning a proper deny in Claude Code?*

Claude Code routes them the same way. A `PreToolUse` hook that blocks by exiting with code 2 is handled like `permissionDecision: "deny"`: the tool call is prevented, and whatever the script wrote to stderr is what Claude sees as the denial reason. Send the message to stderr and make it something Claude can act on:

```bash
echo "Do not edit generated files; change the template instead." >&2
exit 2
```

The JSON route delivers its explanation to Claude through `permissionDecisionReason` inside `hookSpecificOutput`.